The founder of a language-tutoring app adds up token counts from every response in a spreadsheet and still cannot say which team or model consumed the most last month. Anthropic offers an organization-wide report for this. In a Claude Console organization, the usage endpoint of the Usage and Cost API, `/v1/organizations/usage_report/messages`, tracks token consumption across the whole organization and breaks it down by model, workspace and service tier. It gives precise counts, so she no longer relies only on response token counting.

The endpoint is part of the Admin API, so she authenticates with a Console Admin API key or another Admin API credential; a key scoped to a single workspace does not work. The Usage and Cost API is legacy but supported for Console organizations. New integrations should use the Usage and Cost Analytics API, which is in beta.